**Q: I thought the Anthropic TypeScript SDK had nothing for adding or removing tools partway through a conversation. Has that changed?**

It changed in the summer of 2026, across two consecutive releases of the Anthropic TypeScript SDK. Version 0.115.0 (2026-07-24) added tool addition and removal blocks along with `tool_change` events. Version 0.116.0 (2026-08-07) then added the beta named `mid-conversation-tool-changes-2026-07-01`.

To have the blocks, the events and the beta value together, use 0.116.0 or later, since 0.115.0 predates the beta value. The date inside the beta's name, 2026-07-01, is part of the identifier and differs from the date of the SDK release that added it.